**A Windows default to check after installing the plugin**

Marek installs the Claude Code plugin in Android Studio on his Windows laptop and assumes that only his own machine can reach it. On Windows, **Accept connections from all network interfaces** is on by default, so the port of the plugin's `ide` MCP server is reachable from his local network. Session traffic and the auth token travel in cleartext when Claude Code connects over the network.

He runs Claude Code directly on Windows, where it reaches the IDE over loopback. He opens **Settings → Tools → Claude Code [Beta] → Networking (Advanced)**, turns the setting off, and restarts the IDE.

The exception is a setup where Claude Code can't reach the IDE over loopback, as with WSL2's default NAT networking. To turn the setting off on WSL2, a user switches to mirrored networking first, which requires Windows 11 22H2 or later.